# Decision Guide: Value Datum, Aggregate Datum or Data Cube

The ASM schema overview in Anthropic's bio-research plugin (instrument-data-to-allotrope skill) describes three patterns for holding data in the Allotrope Simple Model, a JSON standard for lab instrument output. The shape of the data points to the pattern.

**One number with a unit calls for a value datum.** The overview's example is `{"value": 1.5, "unit": "mL"}`. Units vary by field. In the UV-Vis schema, `spectrophotometry/REC/2024/06/spectrophotometry.schema.json`, `wavelength` is in nm, `pathlength` is in cm, `transmittance` is a percentage, `absorbance` is dimensionless and `concentration` comes with units.

**Several related values call for an aggregate datum.** They are listed in a `measurement-document` array, which sits inside a `measurement-aggregate-document`.

**Multi-dimensional arrays call for a data cube.** It has two halves:

```json
{
  "cube-structure": {
    "dimensions": [{"@componentDatatype": "double", "concept": "elapsed time"}],
    "measures": [{"@componentDatatype": "double", "concept": "absorbance"}]
  },
  "data": {
    "dimensions": [[0, 1, 2, 3, 4]],
    "measures": [[0.1, 0.2, 0.3, 0.4, 0.5]]
  }
}
```

The `cube-structure` object declares what the `dimensions` and `measures` are, giving each an `@componentDatatype` and a `concept`. The `data` object holds the matching arrays of values. Here five elapsed-time points line up with five absorbance values.

Chromatography has a cube among its key fields. The schema given for it, `liquid-chromatography/REC/2023/09/liquid-chromatography.schema.json`, lists `chromatogram-data-cube` alongside `retention-time` (in minutes), `peak-area`, `peak-height` and `peak-width`.